A computer science student has pieced together a video-chat project from several snippets and is unsure which call has to come before which. The Video SDK reference in the Zoom plugin, from Anthropic's knowledge-work-plugins repository, says developers frequently call APIs out of order and labels lifecycle ordering a "Very Common Bug". It gives this required order for the Zoom Video SDK:

```js
client = ZoomVideo.createClient()
await client.init(...)
await client.join(...)
stream = client.getMediaStream()
await stream.startVideo()
await stream.startAudio()
```

The client is created first, then initialized, then joined to the session. Only after the join is the media stream fetched, and the last step is starting video or audio on that stream, which the reference writes as `await stream.startVideo()` / `await stream.startAudio()`. The student can compare her snippets against these five steps.